On-brand design work starts with adding a brand, and four tools in one Claude plugin carry that word in their names: `brand_create`, `brand_list`, `brand_show`, and `brand_update`. They sit in a longer tool list next to twelve canvas tools and eight others. The plugin that includes this set of four is Moda - Slides and Designs, found in the Claude marketplace.